**Shared key across CI jobs: is a matching `api_key_id` enough?**

All of our pipeline runs upload to the Claude Platform Plugins API with one key. After a `5xx`, I assume any version whose `created_by` shows our `api_key_id` came from my run. Correct?

**Answer:** No. With a shared key, a match only shows that some run using the key stored the version. When several runs share a key, also compare the version's `release_notes` with the value that your run uploaded. The same comparison applies when you do not know your key's `api_key_id` at all.

This only works if builds can be told apart, so give every build its own `release_notes` value. Two builds that send identical notes leave you unable to tell, and a version that you cannot identify should be treated as not yours.